**Changed a channel's reply mode via the Claude Tag API, got 409, yet the new mode seems active. How?**

You probably hit one of two exceptions. Normally a `409` from the Claude Tag API (in beta, for Claude Enterprise organizations) means none of the changes you asked for were made. On a channel shared across workspaces of a Slack Enterprise Grid, however, a change to the reply mode might have taken effect despite the `409`. Read the channel to see its actual state.

The other exception concerns setup requests. One of those might have set the channel up before failing, in which case it returns the code `slack_channel_set_up_settings_conflict`. Outside these two cases, a `409` leaves your requested changes unapplied.